`ownedSession()` is a function in `lib/owned-session.ts` of the assistant-ui × Claude Managed Agents quickstart (anthropics/claude-quickstarts). By the project's conventions, every route under `app/api/sessions/[id]/` must pass the session id through it before touching the API. File downloads carry one more check, that the file belongs to that session. The project's CLAUDE.md also states: "Don't add a session-less file route."